**Why Claude SDK streaming code passes whole blocks through**

New content block types keep appearing in the Claude API, and streaming code can't assume that each is built from deltas. The default that Anthropic's Claude SDKs share is therefore to pass a block along whole. Existing types show the variety. A compaction block comes as a placeholder followed by a single delta, whereas `redacted_thinking` blocks and the results of server tools and MCP tools are already finished in `content_block_start`.